# Troubleshooting: output tokens far exceed the thinking text I received

**Symptom.** You call Claude Sonnet 5.5 (`claude-sonnet-5-5`) through the Anthropic Python SDK with extended thinking set to `thinking={"type": "adaptive", "display": "summarized"}`. The reasoning you get back is a few short sentences, yet `response.usage.output_tokens` is much larger than that text and the answer seem to justify.

**Cause.** This is expected. With `"summarized"`, the thinking blocks contain only a summary, while `output_tokens` counts all of the model's thinking plus its final answer. The summary's length is no guide to the thinking tokens used.

**Check what you are comparing.** Summing `len(block.thinking)` over the thinking blocks yields characters, which cannot be set directly against a token count.

**Rule out the input side.** Prompt size is reported separately. `client.messages.count_tokens` returns it as `.input_tokens` before you send, and `response.usage.input_tokens` gives the actual value afterward.

**Approximate the thinking share.** Estimate the answer at 1.3 tokens per word, then subtract from the output total. Because this rests on word count, treat the result as rough.

```python
before = client.messages.count_tokens(model="claude-sonnet-5-5", messages=messages).input_tokens

response = client.messages.create(
    model="claude-sonnet-5-5",
    max_tokens=16000,
    thinking={"type": "adaptive", "display": "summarized"},
    output_config={"effort": "xhigh"},
    messages=messages,
)

summary_chars = sum(len(block.thinking) for block in response.content if block.type == "thinking")
final_answer_tokens = sum(
    len(block.text.split()) * 1.3 for block in response.content if block.type == "text"
)
print(before, response.usage.input_tokens)
print(summary_chars, response.usage.output_tokens - int(final_answer_tokens))
```

**Reference run.** On a five-talk scheduling puzzle at effort `"xhigh"`, the Claude Cookbook recorded 102 input tokens from both sources and 1595 output tokens. About 518 of those were estimated for the answer, leaving roughly 1077 for thinking, while the returned summary was 457 characters.